The brand manager at a hotel group spends her Fridays fixing slides and handouts that regional offices have made in the wrong style. She can't assign a designer to every file, and she wants materials to match the company's guidelines from the first draft.

For teams using Claude Design, Anthropic's answer is to import the company's design system into the product. Anthropic calls this the one setup step that makes every output follow a company's brand guidelines. In its words, the import "keeps every deck, doc, and graphic on brand, with no designer in the loop." That last phrase addresses her staffing problem, since by Anthropic's description a designer doesn't have to be involved in each piece. How to do the import is one of three topics in Anthropic's on-demand webinar "Getting Started with Claude Design".